Someone who wants Claude to look through their inbox and write email replies that sound like them can find a plugin for that purpose in the Claude marketplace. Its name is Fyxer. Inbox search and reply drafting in the user's own voice are the two functions named at the top of its marketplace listing.